# Worked example: checking an era, then upgrading mcpdo

A developer uses `mcpdo`, the experimental connection client in `@modelcontextprotocol/inspector`, to test a catalog server named `my-server` on the modern protocol era.

The catalog entry has its own `protocolEra`, and `--era` overrides it. The accepted values are `legacy`, `auto` and `modern`, the same eras that the other MCP Inspector clients negotiate. For an ad-hoc target such as a URL, this flag would be the sole means of choosing one.

```bash
mcpdo connect my-server --era modern
mcpdo connections/list
mcpdo connections/show my-server
```

The list tags each connection as `[legacy]` or `[modern]`. The `show` command adds the negotiated version, server info and capabilities, along with the supported-versions list when a probe of the server took place.

Next the developer looks at `mcpdod`, the background daemon holding the connection. `mcpdo daemon status` says whether it is running and reports its connections and idle countdown. Its socket, lock, token and log live in the directory given by `MCP_INSPECTOR_DAEMON_DIR`. That variable is unset here and so is `MCP_STORAGE_DIR`, the first fallback, which leaves `~/.mcp-inspector`.

Then the package is upgraded while the connection is open. The daemon exits by itself only about a minute after its last connection closes, so the old one is still running. The new client refuses it with `daemon_version_mismatch`, because the two come from different releases. The fix is to stop it and reconnect:

```bash
mcpdo daemon stop
mcpdo connect my-server --era modern
```

The first command closes every connection and ends the daemon, and the second starts a fresh daemon from the new release.